Dmitri lowered `MAX_MCP_OUTPUT_TOKENS` to keep his Claude Code conversations lean, yet the schema tool on his team's database MCP server still returns long text inline. The screenshot tool on another server obeys the new number. Nothing is broken; the variable has a defined scope.

`MAX_MCP_OUTPUT_TOKENS`, the environment variable that caps MCP tool output (25,000 tokens by default), applies to tools that don't declare their own limit. The schema tool declares one in its `tools/list` entry:

```json
{
  "name": "get_schema",
  "description": "Returns the full database schema",
  "_meta": {
    "anthropic/maxResultSizeChars": 200000
  }
}
```

A tool that sets `anthropic/maxResultSizeChars` uses that value for text content, regardless of what the variable is set to. Tools that return image data are still subject to `MAX_MCP_OUTPUT_TOKENS`.